Switching from system audio to the virtual audio devices in the SDK is a fix that the Zoom plugin for Claude offers to developers who work with the Zoom Video SDK for Linux. The plugin, kept at `partner-built/zoom-plugin` in the anthropics/knowledge-work-plugins repository, gives this solution for one specific problem, which its PulseAudio troubleshooting guide titles "No audio in Docker".